**Channels and Skills from MCP servers by plan**

Channels and Skills from MCP servers are Claude Code features that are available on the Pro, Max, and Ultra plans. On Team and Enterprise, they are Admin-enabled, which means that each one is off until an organization admin turns it on. These plan rules cover sessions signed in with a claude.ai account. Enterprise organizations with the HIPAA configuration applied also have some plan features turned off.